The Message Batches API has three timing figures for Claude developers to remember. Most batches, meaning groups of Messages API requests processed asynchronously, complete within 1 hour. The maximum is 24 hours. Results remain available for 29 days, and that period is counted from the batch's creation, not from its completion. A batch that runs for a long time therefore leaves a little less of the window for retrieval.